**Q: I had to stop halfway through the Claude Office add-in setup wizard yesterday. My understanding is that it can pick up where I left off. Correct?**

Correct. The `/claude-for-msft-365-install:setup` command keeps a setup log at `~/Desktop/claude-for-msft-365-install-setup.md`, with `~` resolved for your platform. Before anything else, the command tells Claude to read that file if it exists, since it may be resuming a prior run and can skip steps already completed. For each run, Claude is told to start a new section in the log headed `## Run — <timestamp>` and to append every command along with its captured output, such as IDs and URLs, as the work proceeds.